**Reserved marketplace names**

Reserved marketplace names are names that an organization plugin marketplace on Claude's Team or Enterprise plan can't use. There are seven:

- `claude-code-marketplace`
- `claude-code-plugins`
- `claude-plugins-official`
- `anthropic-marketplace`
- `anthropic-plugins`
- `agent-skills`
- `life-sciences`

In addition to these exact names, any name that impersonates an official Anthropic marketplace is blocked.